Wei, a junior DevOps engineer, has inherited a notes file with several identifiers in it. Some begin with `tnl_` and others with `tcrt_`. He has to attach a certificate authority's certificate to the staging tunnel and isn't sure which value goes into the URL.

The Create Tunnel Certificate endpoint of the Claude API, `POST /v1/tunnels/{tunnel_id}/certificates`, has one path parameter. It is `tunnel_id`, a string holding the ID of the tunnel, in the form `tnl_...`. Values prefixed with `tcrt_` identify certificates, so they are the wrong choice for that slot. If Wei keeps the staging tunnel's `tnl_` value in a shell variable called `TUNNEL_ID`, the URL is:

```
https://api.anthropic.com/v1/tunnels/$TUNNEL_ID/certificates
```

This endpoint is part of the Tunnels API, a research preview that may change without a deprecation period and that requires the `anthropic-beta: mcp-tunnels-2026-06-22` header.